**Do I get anything for finishing the advanced MCP course?**

*I'm pretty new to all this and thinking about taking the advanced Model Context Protocol course on Claude Academy. Is there some kind of test at the end? And is there anything to show that I finished?*

Both exist. "Model Context Protocol: Advanced Topics" closes with a quiz titled "Assessment on MCP concepts", and the course offers a completion badge. The quiz is in the final section, "Assessment and next steps". Before you reach it, the course takes you through two teaching sections: "Core MCP features" (sampling, log and progress notifications, and roots) and "Transports and communication" (JSON message types, plus the STDIO and StreamableHTTP transports).